Which entries in a Bundle's repository update can lead to a repository error with status `400`? In the Claude Tag API (beta; Claude Enterprise organizations only), these errors come from a request holding an entry that is missing from the matching list when the list is read now. The comparison is with the same list, so appearing in a different list doesn't change the result. The API's term for an entry like this is an added repository entry.